The Managed Agents versions of `web_search` and `web_fetch` (Claude Managed Agents tools that search the web and fetch a URL) have a different set of options from the Messages API web search and web fetch server tools. Three settings are absent: `max_uses`, `citations` and `cache_control`. Domain filtering uses the same `allowed_domains` and `blocked_domains` names but has two further limits. A list holds at most 64 entries, and a `web_fetch` domain cannot carry a path.